Kenji tests a web shop's checkout by letting Claude Code click through pages with Playwright, connected as an MCP server, a server that gives Claude extra tools. He works in auto mode and has a rule that allows those clicks. After updating, one click is blocked anyway, and he suspects that his rule is broken.

The rule can be fine. Claude Code 2.1.340 changed auto mode to block browser and simulator actions from MCP servers, such as Playwright clicks, when its safety check flags them. The block applies even if a rule allows the action.

The condition matters: the change covers the actions that auto mode's safety check flags. For Kenji, a flagged click in auto mode on 2.1.340 is blocked despite his allow rule, so rewriting the rule is not what decides the outcome.